Epic's internal AI adoption was, in the words of its SVP of R&D Seth Hain, "a very natural progression", because the company gave everyone the ability to explore AI. Speaking at Anthropic's "The Briefing: Enterprise Agents", Hain said pockets of learning often started with one individual and then reached teammates and neighbors. Epic's in-person culture helped, with quick ideas traded in the break room or hallway. The company later created internal tools that showed who was using AI and what they were doing with it.